An escape-room puzzle generator has an allowlist that turns on its reasoning sidebar only when the model ID contains "opus", "sonnet" or "haiku". When the developer tries `claude-fable-5-2`, the sidebar stays off because of that check.

The allowlist is too narrow. The sidebar uses streaming thinking summaries on Claude Platform, which streams a summary of Claude's thinking when `display` is `"summarized"` in the `thinking` parameter. The feature supports three Fable models and four Mythos models:

```python
SUMMARY_MODELS = {
    "claude-fable-5", "claude-fable-5-1", "claude-fable-5-2",
    "claude-mythos-5", "claude-mythos-5-1", "claude-mythos-5-2",
    "claude-mythos-preview",
}
```

Adding this Python set of exact IDs to the check enables the sidebar for those families. The sidebar should still handle replies without a summary, because Claude can skip thinking and start the stream with text.